To trace where measurements live in an Allotrope Simple Model (ASM) JSON file, start at the innermost level, the `measurement-document` array. It is wrapped in a `measurement-aggregate-document`, which appears in each entry of the `<technique>-document` array. That array stands beside a `device-system-document`, and both belong to the enclosing key, `<technique>-aggregate-document`. The instrument-data-to-allotrope skill of Anthropic's bio-research plugin documents this hierarchy for laboratory instrument data in its ASM schema overview.